An application appends two system entries back to back after a plain assistant reply: one has empty `content` and only sets `output_config.effort`, and the other holds a text instruction. The Claude Messages API returns a 400 error. By itself, the effort entry (per-message effort is in beta) could have followed that reply. Paired with text, it loses that freedom, because consecutive `system` messages are judged together. The pair needs a `user` turn, or an `assistant` turn ending in a server tool result, directly before it, and either an `assistant` turn or nothing after it.